**Q: My understanding is that the harness's own end-to-end tests in the Long-Horizon Coding Agent Demo are a reachability check on the deployed preview. Correct?**

A: Correct. In the archived anthropics/riv2025-long-horizon-coding-agent-demo repository, the harness (the system that runs the agent) has Playwright smoke tests in `e2e-tests/smoke.spec.ts`, and they verify that the deployed preview URL is reachable. The ONBOARDING.md guide gives this command for running them:

```bash
npm test:e2e
```

A separate configuration file, `playwright.config.staging.ts`, points Playwright at the staging CloudFront URL. These smoke tests are distinct from the tests of the generated app, which the agent writes itself while building it.